**Which credential lists groups with Claude Code managed settings**

Before a tool can read the list of RBAC Groups that have Claude Code managed settings, it needs the right kind of key. The accepted credential has two properties: it is an Admin API key at the organization level, and it carries the scope `read:claude_code_managed_settings`. The request it authorizes is `GET /v1/organizations/claude_code/managed_settings/rbac_groups`, an endpoint of the Claude Code Managed Settings API. That API is in beta and restricted to Claude Enterprise organizations.